**Q: Our team habit is one big "perf and cost" PR per quarter. Any reason to break that up for Claude API cost work?**

Yes. In a Claude API cost-optimization pass, every lever (a single cost-cutting change, such as prompt caching or lower `effort`) gets its own diff so that effects can be attributed. If cost per task drops or the pass rate slips after a bundled change, you can't tell which lever caused it.

Each diff also carries exactly one of three tags:

- *applied and measured*
- *proposed*
- *needs an eval*

Number the diffs in application order, with free wins first, then effort and budgets, then model changes.